**Q: Testing passed, but only my test users can sign in with Claude. How do I open it to everyone, and can I submit my connector's sign-in option right after?**

Publish the OAuth app, if you haven't yet. Publishing submits the app for Anthropic's review so that any Claude user can sign in through it; until then, an app in testing accepts only its test users.

In the usual order for signing in with Claude (beta), you then wait until the app's status is **Active**. Once it is, move on to submitting the connector's sign-in option, which Anthropic also reviews. The exception is when the Claude Console offers to submit the app and the option together, in which case you can send both at once.